An operations lead at a furniture distributor has started using Claude Cowork and asks a practical question. Most of his company's daily talk happens in team chat, so how would Cowork get at it, and what sits between the two?

The link is the Slack plugin, listed in the claude.com plugin marketplace. It connects Claude Cowork directly to a Slack workspace, and the connection runs through the official Slack MCP server.

For the operations lead, the setup step is connecting his company's Slack workspace. After that, he can interact naturally with channels and conversations, using prompts such as "Find discussions about Q3 planning". According to the plugin's listing, authentication, permissions and Slack formatting are handled by the plugin automatically.